A multi-step process that must run in a particular order calls for a Claude skill that states the order of steps explicitly, records which steps depend on earlier ones, validates at every stage, and includes instructions for rolling back when something fails. Those four techniques make up the first of the five patterns in Anthropic's "The Complete Guide to Building Skills for Claude", a pattern named sequential workflow orchestration.